**"Allow for all tasks" is grayed out in Cowork, but our tool policy allows the tool. Bug?**

No. On Claude Team and Enterprise plans with separate Chat and Cowork options, that choice is grayed out in Cowork's approval dialog whenever **Allow "Always allow" for connector tools** is off, which is the default, even if organization-wide tool policies permit those tools. Always-allow preferences that you saved earlier for write tools are ignored too, so you approve those tools task by task until an owner enables the setting in **Organization settings > Capabilities**. The setting has two exceptions: it doesn't cover scheduled tasks, and it doesn't cover tasks running on a member's computer in Automatically approve mode (the mode in which Claude proceeds without stopping to ask at each step).